A freelance assistant manages Etsy shops for several craft sellers. One client needs videos added, another needs image descriptions, and a third wants a picture for each colour. He wonders whether one tool covers all of these requests.

The Bulk Photo & Video Upload for Etsy plugin in the Claude marketplace includes five skills, each a named part of the plugin meant for one kind of seller request:

- `add-listing-videos` adds or swaps a listing video.
- `bulk-upload-photos` uploads photos to one or many listings.
- `find-photo-gaps` finds listings with few photos, no video, no alt text or a weak main photo.
- `main-photo-and-alt-text` chooses the main photo and writes alt text (image descriptions).
- `photos-for-options` links photos to options such as colours or styles.

His three clients' requests fall under `add-listing-videos`, `main-photo-and-alt-text` and `photos-for-options`, in that order.